**Preventing a silent downgrade of a gap's severity**

A reviewing lawyer has no way to notice when a gap's severity is quietly lowered between one skill and the next. For that reason, a gap that arrives from upstream rated 🔴 or 🟠 keeps its rating in the Bottom line of the Policy Redraft Memo. The rule is called a severity floor, and the plugin's CLAUDE.md covers it under `## Cross-skill severity floor`. It is applied by `/policy-redraft`, a skill of the regulatory-legal plugin in Anthropic's claude-for-legal GitHub repository.